**Why Claude Code may refuse to start over a temp path**

On Linux and macOS, a Claude Code session won't begin unless Claude Code has a usable private temp directory. If creating it fails, or an existing entry at the intended path doesn't pass the safety checks, you get an explanation on stderr and exit code 1. The parent location is the system temp directory unless `CLAUDE_CODE_TMPDIR` overrides it, and the directory itself is named `claude-<uid>`, as in `/tmp/claude-501`.